A network engineer has to draw the connections for a change review before the company deploys a service that brokers Claude traffic. She needs to know what talks to the service, what it talks to, and where it keeps state.

For Claude apps gateway, which is self-hosted inside the organization's infrastructure, the inbound side has two kinds of client. Claude Code clients and Claude Desktop connect over HTTPS with bearer tokens.

The gateway itself has four connections:

- It signs users in against the organization's identity provider (IdP).
- It stores auth state in PostgreSQL.
- It relays telemetry to the organization's OpenTelemetry Protocol (OTLP) collector.
- It forwards inference to the upstream provider: Amazon Bedrock, Claude Platform on AWS, Google Cloud, Microsoft Foundry, or the Anthropic API.

She places the gateway on the private network, because `/login` refuses a gateway on a public address.